**`getContextUsage()` in the TypeScript Agent SDK: does it take any arguments?**

It takes one optional setting, `detail`, which picks the method Claude Code uses to count the tokens in each context category. The two values are `'full'` and `'summary'`. If you pass nothing, you get `'full'`, which counts each category with token-counting API requests. `'summary'` relies on the last response's usage plus local estimates.

```typescript
// q is the Query object that query() returned
const full = await q.getContextUsage(); // detail defaults to 'full'
const quick = await q.getContextUsage({ detail: "summary" });
```

Check your installed version first, because the `detail` argument requires Agent SDK v0.3.257 or later.